A person can enroll in a trial and still refuse to let their specimens and data be used in later research, with no effect on their place in the study. To keep the two decisions apart, the future-use choice appears in its own part of the informed consent form (ICF) or on a consent form of its own. That voluntary arrangement is what Anthropic's clinical-trial-protocol skill, in the `anthropics/life-sciences` repository, instructs for Section 10.4 of the protocols it drafts.